**Q: I'm switching to the claude-quickstarts version of the Managed Agents MCP server and want to carry my token setting over. Can I just keep `CMA_MCP_TOKEN` and the short secret I was using?**

Both parts need attention. The bearer token variable was renamed in the move from claude-cookbooks: the server in `mcp-server-typescript` uses `MANAGED_AGENTS_MCP_TOKEN`, not `CMA_MCP_TOKEN`. Put your token under the new name.

There is also a length requirement. The token has to be at least 32 characters long, and with anything shorter the HTTP server refuses to start. If your existing secret has 32 or more characters, it meets that rule. If it is shorter, replace it with a longer one before starting the HTTP server.